**`registration_pending` (Claude API Plugins error)**

`registration_pending` is an error code of the Claude API's organization Plugins resource, and its HTTP status is 503. It means that the Plugin version was stored but is not yet usable in claude.ai. Two fields, `plugin_id` and `plugin_version_id`, identify what was stored. They arrive in `details`, which is a `RegistrationPendingErrorDetails` object:

```
error_code: "registration_pending"
plugin_id: string
plugin_version_id: string
```